`${CLAUDE_PLUGIN_ROOT}/examples/` is the directory where the hookify plugin, part of Anthropic's claude-plugins-official repository, keeps example rule files. The `/hookify:list` command mentions it only in its response for projects that have no rules configured, where the message closes with this line:

```
Check `${CLAUDE_PLUGIN_ROOT}/examples/` for example rule files.
```